The transition proposed in SEP-3398, the Model Context Protocol (MCP) release cycle proposal accepted on 2026-10-14, changes one existing date. It moves the MCP specification's December 2026 release target to late March 2027. After that release, the recurring cadence applies, with specification releases every six months in March and September.